Priya runs the scheduling tools for a tutoring agency and is about to open a public URL that Zoom will call when things happen on the account. She wants to know what checks stand between that URL and anyone who might send it fake messages.

The webhook verification reference in the partner-built Zoom plugin, part of the anthropics/knowledge-work-plugins GitHub repository, says Zoom provides two verification mechanisms, and they work at different moments:

1. **URL validation** verifies your endpoint during setup, when you configure the webhook address.
2. **Request signature** verification checks each webhook request as it arrives.

A webhook here is an HTTP request that Zoom sends to your server. Priya needs both checks. The first covers her endpoint at setup time, and the second lets her server confirm that every later request came from Zoom.